**`ANTHROPIC_MODEL`, `MAX_TOKENS` and `MAX_TOOL_TURNS` in the Python MCP client tutorial**

These three constants appear at the top of `client.py` in the Python version of the Model Context Protocol (MCP) tutorial "Build an MCP client" (docs version 2026-07-28):

```python
ANTHROPIC_MODEL = "claude-haiku-5-5"
MAX_TOKENS = 10000
MAX_TOOL_TURNS = 10
```

The size of `MAX_TOKENS` follows from how `claude-haiku-5-5` behaves. It thinks adaptively unless told otherwise, and `max_tokens` caps its thinking and its reply together. The value therefore has to leave room for both parts.